# Three teams, three starting points for serving claimed work

Each team below runs a `self_hosted` environment on Claude Managed Agents (beta, header `managed-agents-2026-04-01`). A work item is an entry in the environment's queue that represents a session.

**The Go team launches containers.** They want no tools running in the polling process and start a sandbox for every session. `environments.NewWorkPoller()` fits (Python `work.poller()`, TypeScript `new WorkPoller()`): it polls the queue and hands over each claimed session, leaving the handling to their code.

**The TypeScript team has a claimed item and wants it served.** Their poller is `ant beta:worker poll --on-work`, though custom polling code would qualify too. They call `handleItem()` on `EnvironmentWorker` (Python `handle_item()`, Go `HandleItem()`), which handles that one item and returns once the worker finishes with its session. `run()` (Go `Run()`) is the wrong entry point here, since it runs indefinitely and takes sessions as they arrive. Any argument they omit falls back to the environment:

| TypeScript | Python | Go | Fallback |
| --- | --- | --- | --- |
| `workId` | `work_id` | `WorkID` | `ANTHROPIC_WORK_ID` |
| `sessionId` | `session_id` | `SessionID` | `ANTHROPIC_SESSION_ID` |
| `environmentId` | `environment_id` | `EnvironmentID` | `ANTHROPIC_ENVIRONMENT_ID` |
| `workSecret` | `work_secret` | `WorkSecret` | `ANTHROPIC_WORK_SECRET` |

The CLI poller provides the first three variables to the `--on-work` script. Setting `ANTHROPIC_WORK_SECRET` is the team's own job.

**The Python team needs only tool execution.** The work is claimed, and they hold a session ID and a tool list. `client.beta.sessions.events.tool_runner()` runs the tool calls for that single session. Its counterparts are `client.beta.sessions.events.toolRunner()` in TypeScript and `client.Beta.Sessions.Events.NewToolRunner()` in Go.